`{ "source": "skills-dir" }` is an entry for Claude Code's `blockedMarketplaces` setting, the managed-only blocklist of plugin marketplace sources. Adding it blocks `@skills-dir` plugins, which are the plugins that load from `~/.claude/skills/` or from a project's `.claude/skills/` directory. An organization deploys it in `managed-settings.json`:

```json
{
  "blockedMarketplaces": [
    { "source": "skills-dir" }
  ]
}
```